**If I set a task budget, do I need to keep adding "you have N tokens left" to my prompts so Claude knows where it stands?**

No, the server handles that. When a request uses task budgets, a Claude API beta enabled by the header `task-budgets-2026-03-13`, a budget-countdown marker is injected server-side throughout the conversation. The marker tells the model how many tokens are left in the current agentic loop.

That figure changes as the model produces thinking, tool calls, and output, and also as it processes the tool results you send back. Supported models, for example `claude-opus-5-6`, read this signal to pace their work and to finish gracefully as the budget runs down.